`headers` on a Claude API telemetry destination (beta) is an optional map of request headers that the API attaches to every delivery to the OpenTelemetry collector. Its usual content is the collector's authentication header, for example `authorization`. The values are write-only, so the API never returns them. Reading the destination shows only `header_names`, an array with the names of the registered headers.

```json
{"headers": {"authorization": "<collector credential>"}}
```